**`SessionMessage.parent_tool_use_id`**

`parent_tool_use_id` is a `string | null` property of `SessionMessage`, the message type returned by `getSessionMessages()` in the TypeScript Agent SDK. On a subagent message, it holds the `tool_use_id` of the `Agent` or `Skill` tool call that started the subagent. The value is `null` for messages of the main session, and it is also `null` for older sessions.

```typescript
import { getSessionMessages } from "@anthropic-ai/claude-agent-sdk";

async function show(sessionId: string) {
  for (const msg of await getSessionMessages(sessionId)) {
    console.log(msg.uuid, msg.parent_tool_use_id);
  }
}
```